**Archive Environment on Claude Platform on AWS (beta)**

Archive Environment on Claude Platform on AWS is called at the regional host `aws-external-anthropic.$AWS_REGION.api.aws`, with the request signed using AWS SigV4. In curl, `--aws-sigv4` sets the signing string, `--user` supplies the access key ID and secret access key, `x-amz-security-token` carries the session token, and `anthropic-workspace-id` names the workspace. The archived environment cannot be used for new sessions.

```bash
curl https://aws-external-anthropic.$AWS_REGION.api.aws/v1/environments/$ENVIRONMENT_ID/archive \
    -X POST \
    -H 'anthropic-version: 2026-10-21' \
    -H 'anthropic-beta: managed-agents-2026-04-01' \
    --aws-sigv4 "aws:amz:$AWS_REGION:aws-external-anthropic" \
    --user "$AWS_ACCESS_KEY_ID:$AWS_SECRET_ACCESS_KEY" \
    -H "x-amz-security-token: $AWS_SESSION_TOKEN" \
    -H "anthropic-workspace-id: $ANTHROPIC_AWS_WORKSPACE_ID"
```